Prep documents, call scripts and customer emails that Cox Communications sellers once built by hand are assembled automatically, pulling in account history, product usage, earlier call-center sentiment, propensity to buy, publicly sourced competitive intelligence and a recommended script specific to the micro-industry. According to a Claude case study dated June 29, 2026, the agent doing this can also help surface high-priority opportunities and help sellers pursue them. It is SAMI, the sales member of Cox's "ami" agents, which picks up where the marketing agent CAMI leaves off and uses Claude via Amazon Bedrock.